The `user-profiles` subcommand edits code for products whose end customers use Claude through them. After the change, the code creates user profiles and attributes requests to those end customers. It is part of the Messages API side of the `claude-api` Agent Skill, specifically the copy of the skill bundled with the latest version of Claude Code.

```text
/claude-api user-profiles
```